**Q: We can fund only one pre-release security improvement. I heard Anthropic ranks scanning our own code with an AI model first. True?**

True, within the "Find bugs before you ship them" recommendation of Anthropic's article "Preparing your security program for AI-accelerated offense." The article singles out AI vulnerability scanning as the one thing to implement from that recommendation. The logic is to scan your own code and systems with the same kind of model an attacker would use, before they do. Anthropic says you can do this with a large language model (LLM) today, and it lists three requirements: an isolated agent, a verification step to filter noise, and a path into your existing triage process.